**If I duplicate a listing with the Create Listing for Etsy plugin, I assume it copies everything word for word, text included?**

Not the text. The `copy-a-listing` skill in Create Listing for Etsy, a Claude marketplace plugin, makes a new Etsy listing from one you already have, for a similar product. What it reuses from the existing listing are the facts, photos, options and personalization. The new listing gets new text rather than a repeat of the old wording. The skill is used when a seller wants to duplicate or clone a listing, and the starting point is a listing that the seller already owns.